Two engineers at a logistics company start Python projects in the same week. Tomasz needs a script that asks Claude once to summarize a folder of shipping logs and then exits. Priya is building an assistant that warehouse planners talk with back and forth through a shift. They wonder whether they should begin from the same starting code.

The Python Agent SDK (`claude-agent-sdk`) offers two ways to interact with Claude Code, and each engineer fits a different one. The `query()` function is meant for one-off tasks, which describes Tomasz's log summary: one prompt goes in and the resulting messages come out. The `ClaudeSDKClient` class is meant for continuous conversations, which describes Priya's assistant, where many exchanges share one context. Tomasz calls `query()`, and Priya builds on `ClaudeSDKClient`.